**`storage_bucket_unreadable` compared with `customer_storage_refusal_unattributed`**

`storage_bucket_unreadable` is the `error.details.error_code` value that the Safety Cases API returns with a 400 error when your bucket refused a message read (a request to read a flagged message). A related value, `customer_storage_refusal_unattributed`, leaves the culprit open: either the bucket or your customer-managed key refused, and Anthropic can't determine which, so examine both. Correct the cause and send the read again. A 400 that persists is a reason to contact your Anthropic account team.